**`CLAUDE_RUNNER_EXIT_REASON` in the `post-session` hook**

`CLAUDE_RUNNER_EXIT_REASON` is a variable of the `post-session` hook in Claude Code self-hosted environments, which are in public beta on Team and Enterprise plans. It classifies clean handoffs differently from the runner's Prometheus session counters. The variable reports four events as `interrupted`: a release, a startup timeout, a server deassign, and an archive or delete that the poll noticed first. The counters record those same events as `completed`, since the slot was handed back cleanly. Reconciling hook receipts directly against `sessions_completed_total` undercounts completions.